**The portfolio-monitoring skill**

`portfolio-monitoring` is a skill in the Valuation Reviewer plugin from the Claude marketplace on claude.com. It tracks and analyzes how portfolio companies perform against plan. The skill ingests monthly or quarterly financial packages in Excel or PDF form and extracts KPIs (key performance indicators) from them. It also flags variances to budget, meaning places where results differ from what was budgeted, and produces summary dashboards.